**Account information and workspaces in a contract plugin for Claude**

Account information, an account summary and a list of workspaces each have a matching tool name in one Claude marketplace plugin: `signeasy_get_account_info`, `signeasy_get_account_summary` and `signeasy_list_workspaces`, in that order. These three are part of a set of 24 tools whose broader purpose, according to the listing, is checking contract status, recent activity and signer progress. The set belongs to the Signeasy plugin.